Six tools give Claude access to an organization's apps and its live iOS and Android cloud devices. Two begin with "list": `list_apps` and `list_device_sessions`. A matching pair is named `start_device_session` and `stop_device_session`. The remaining two are `screenshot` and `open_revyl_workspace`. Together they make up the tool set of Revyl, a plugin in the Claude marketplace on claude.com.